**Custom roles on Claude Enterprise**

*We want different departments to get different Claude features. I assumed a person on a custom role starts with normal User access and we add to it. Right? And does our Team plan have this?*

No on both counts. Custom roles exist only on Claude Enterprise plans, not on Team plans. They let an organization control feature access at the group level, which fits your department-by-department goal. They don't build on the User role, though. A member set to "Custom roles" has no default permissions at all. That member's access comes entirely from the custom roles assigned to the groups they belong to, so anything you want them to use has to be granted through those groups' custom roles.